A structural biology lecturer wants a quick, hands-on way to see whether Claude can merge numbers with prose, using public data instead of her own.

Lesson 34 of AI Fluency for Scientists (a beta Claude Academy course), titled "Push the data capabilities: bring your data together," takes 3 minutes and uses two open datasets on human hemoglobin. One is a 3D structure from the Protein Data Bank, giving atom positions measured by X-ray crystallography; it is mostly coordinates. The other is a curated UniProt record of variants in the beta chain, summarized from published papers; it is mostly text. She downloads both files, saving the page as a file if one opens as text in the browser, then attaches both in her course chat with Claude.